**Look for a `uprof_` ID before creating anything**

Before creating a profile for an end customer joining Enterprise Frontier Safeguards (EFS, beta) on Claude Models on Google Cloud (Google managed), a platform checks whether it has a user profile for them from earlier, identifiable by an ID that begins with `uprof_`. Finding one changes the onboarding step. A second profile is not created, and the platform instead takes the profile it found and marks it as eligible.